**Company Fit and Note Keywords in lead-triage Scoring**

The lead-triage skill belongs to Anthropic's Small Business plugin, published in the GitHub repository anthropics/knowledge-work-plugins. It scores HubSpot leads on a 0–100 composite. Company fit and urgency are two parts of that composite, each worth 0 to 25 points.

Company fit measures how closely a lead's company resembles the ideal customer profile (ICP), the description of the kind of company the owner wants to sell to. When the owner has not stated an ICP, the skill applies a default of any industry and 1–50 employees. Two attributes, industry and size, are compared with the profile:

| Match | Points |
|---|---|
| Industry and size both match the ICP | 25 |
| Size matches, industry unknown | 15 |
| Industry matches, size unknown | 12 |
| Neither matches, or both unknown | 5 |

A size match with an unknown industry therefore scores three points higher than an industry match with an unknown size. The lowest row covers two different situations: a company that misses the profile on both counts and a company with no data on either count each receive 5.

The largest signal in the urgency dimension comes from the text of HubSpot notes. A lead gains +15 when a note contains "urgent," "ASAP," "deadline," or "budget approved." This signal has a precondition: the note bodies have to be fetched and read. The contact field `num_notes` only counts notes, so it cannot fire the signal alone. Note bodies do not arrive with the contact property pull; the skill has Claude retrieve them through the contact-to-notes association and read `hs_note_body`.